**The replacement key is deployed. Can I go ahead and delete the old Claude workspace key right now?**

Disable it first. Open the API keys page in the Claude Console (`platform.claude.com/keys/api-keys`), disable the legacy workspace key, and check that your integration's requests still succeed. Delete the key only after that check passes.

The order matters because the two actions differ. **Delete** is permanent. **Disable** can be reversed with **Re-enable**, which gives you a way back if something was still reading the old key. One condition applies: re-enabling isn't possible while **Allow creating new API keys** is turned off. In the Admin API, a disabled key has `status` `"inactive"`, and a deleted key is listed with `status: "archived"`.